# Worked example: reading a Messages tool runner trace

A Python application uses the Anthropic SDK's Messages tool runner with OpenTelemetry set up. It starts the loop while its own span is current, passes the `conversation_id` option, and sets the output format to JSON. The first request uses `claude-sonnet-5-5`. The loop sends three requests and runs two tool uses, and the first tool's code raises an error.

**Structure.** The SDK emits one `anthropic.messages.tool_runner` span of kind `INTERNAL`, with the application's span as parent. Had no span been current, it would have no parent. Its five children are three `anthropic.messages.create` spans and two tool spans.

**Attributes.**

| Attribute | Value here |
| --- | --- |
| `gen_ai.operation.name` | `invoke_agent` |
| `gen_ai.request.model` | `claude-sonnet-5-5`, the model of the loop's first request |
| `gen_ai.output.type` | `json`, absent if the requests hadn't set JSON output |
| `gen_ai.conversation.id` | The value passed as `conversation_id`, absent without the option |

Other SDK languages spell the option differently: `conversationId` in TypeScript, Java and PHP, `ConversationId` in C#, and `option.WithOpenTelemetryConversationID()` in Go.

**The tool error.** The first tool span has the status `ERROR`, and the loop continues with its next request. The runner span ends when the loop ends.

**Other endings.** If the application had stopped the runner, the runner span's status would be unset. If the third request had failed and ended the loop, `error.type` on the runner span would be that request's error type. A failure of the runner itself gives `client_error`.